**Known destinations versus open-ended browsing**

A logistics company has two agents in development. One checks shipment status against a single carrier API. The other runs scripts that follow links to supplier sites nobody can predict. The lead developer asks how much internet each should get.

In Claude Managed Agents (beta), the `networking` field of a cloud environment governs outbound access from the sandbox where the agent runs. It has two modes:

- `limited` confines the sandbox to the hosts in `allowed_hosts`. Setting `allow_package_managers` and `allow_mcp_servers` to `true` allows additional access.
- `unrestricted` gives full outbound access, apart from a general safety blocklist.

The rule for choosing is to use `limited` unless the agent must reach sites that cannot be listed in advance. The shipment checker belongs on `limited` with the carrier's host listed. Only the supplier agent has a case for `unrestricted`.